**Doing nothing selects the traditional route**

Leave the caller setting out of a Claude API tool definition, and a model such as `claude-sonnet-5-6` is guided to call that tool itself, as in traditional tool use. To steer the tool's use into scripts in the code execution sandbox (tool version `code_execution_20260120` or later), list the code execution caller alone. The guidance is strong in both cases, but the API does not forbid a direct call. The setting is `allowed_callers`, and these are the two forms, with the default first:

```json
"allowed_callers": ["direct"]
```

```json
"allowed_callers": ["code_execution_20260120"]
```